**Q: Python SDK. `client.messages.create` or the beta client for `clear_at`?**

Use the beta client. Turn-scoped system messages, which reach the model for one turn and then cost no tokens, are in beta, so the call is `client.beta.messages.create` with the beta name in `betas`. Append the system message after the user turn and set `clear_at` on it:

```python
client = anthropic.Anthropic()

response = client.beta.messages.create(
    model="claude-opus-5-6",
    max_tokens=4096,
    messages=[
        {"role": "user", "content": "Summarize where the database migration stands."},
        {
            "role": "system",
            "clear_at": "next_user_message",
            "content": "The reader is on call: keep this reply under 50 words.",
        },
    ],
    betas=["mid-conversation-system-clear-at-2026-08-21"],
)
```

Claude Opus 5.6 receives the reminder on this request. It stops rendering once a later user message exists, and an `assistant` turn must come between the two or the request returns a 400 error.